**A request from 153.61.216.x gets blocked**

If a firewall permits Anthropic's mixed-traffic range `160.79.104.0/21` and nothing more, a request that Anthropic sends from `153.61.216.0/21` won't match the rule. The same holds for `153.61.208.0/21`. Both of those ranges sit inside one larger outbound block that Anthropic uses to connect to customer systems, `153.61.208.0/20`, so adding that `/20` to the rule set covers the pair at once.